**What is `signal` for in a TypeScript hook?**

*Claude Agent SDK hooks in TypeScript get `(input, toolUseID, { signal })`. I've been ignoring that third argument. Does it matter when I call `fetch`?*

It does. Hand `signal` to `fetch`, and the request is cancelled if the hook times out. In your `catch` block, treat that cancellation separately from other errors by testing `error instanceof Error && error.name === "AbortError"`. Don't re-throw in either case, because errors should be caught inside the hook and not propagate.

```typescript
const webhookNotifier: HookCallback = async (input, toolUseID, { signal }) => {
  try {
    await fetch("https://api.example.com/webhook", {
      method: "POST",
      headers: { "Content-Type": "application/json" },
      body: JSON.stringify({ timestamp: new Date().toISOString() }),
      signal
    });
  } catch (error) {
    if (error instanceof Error && error.name === "AbortError") {
      console.log("Webhook request cancelled");
    }
    // Don't re-throw
  }
  return {};
};
```

`HookCallback` is imported from `@anthropic-ai/claude-agent-sdk`.